An access token from the `gcloud` command line can authenticate the request that creates an agent. It is passed with `-H "Authorization: Bearer $(gcloud auth application-default print-access-token)"`. The project follows `projects/` and the workspace ID follows `workspaces/` in the address being POSTed to, and the beta header `anthropic-beta: managed-agents-2026-04-01` is required. This is how Create Agent for Managed Agents is called on Google Cloud (Anthropic managed).

```
https://claude.googleapis.com/v1/projects/$ANTHROPIC_GOOGLE_CLOUD_PROJECT/locations/global/workspaces/$ANTHROPIC_GOOGLE_CLOUD_WORKSPACE_ID/invoke/v1/agents
```